**What kinds of mobile apps does the Zoom Plugin have in mind for Video SDK on React Native?**

It names four. The Zoom Plugin is a partner-built Claude plugin for planning, building and debugging Zoom integrations, kept in the anthropics/knowledge-work-plugins repository on GitHub. Its Video SDK skill carries a React Native reference with a page of high-level scenarios, numbered in this order:

1. Branded mobile collaboration app
2. Telehealth/support app
3. Creator/live event companion
4. Enterprise field collaboration

Each scenario gets two short notes that describe how the app works or what to build into it. The page is `skills/video-sdk/react-native/concepts/high-level-scenarios.md` inside the plugin's `partner-built/zoom-plugin` directory.